Because Gross Margin and EBITDA are not meaningful for banks, a Financial Services peer comparison leaves them out and relies on return on equity (ROE), return on assets (ROA), Efficiency Ratio and P/E, optionally adding Net Interest Margin and Loan Loss Reserves. Retail/E-commerce peers do need Gross Margin, along with Revenue Growth and Inventory Turnover; Same-Store Sales and Customer Acquisition Cost may be added, and heavy R&D or CapEx metrics are dropped. Anthropic's comps-analysis skill, in the market-researcher plugin of the financial-services repository on GitHub, sets out both lists.